Business owners spot machine-written email at once because their inboxes are full of it, according to a checklist in Anthropic's small-business plugin. To keep those patterns out of outreach, Claude is told to check each draft against the list before the owner sees it. That checklist is the Slop Test, stored as `reference/slop_test.md` inside the outreach-composer skill in the anthropics/knowledge-work-plugins repository on GitHub.